A doctoral student in history has accumulated dozens of mind maps, and the containers that hold them have names from three abandoned thesis plans. She wonders whether Claude could help tidy the arrangement as well as draw new diagrams.

Folder management is part of the MindMeister MCP server, the connection between a MindMeister workspace and an AI assistant that the MindMeister plugin in the Claude marketplace provides. Once the assistant is authorized, five folder tools are available:

```
mm_folders_create
mm_folders_delete
mm_folders_list
mm_folders_move
mm_folders_rename
```

Each name states its action. For the student's cleanup, `mm_folders_list` lists the folders she has, `mm_folders_create` makes one for the current thesis, and `mm_folders_rename` replaces an outdated name. `mm_folders_move` relocates a folder and `mm_folders_delete` removes one. Moving a map is covered by a separate tool, `mm_maps_move`.